A co-teacher supporting students who are behind worries that a tiered lesson will quietly hand them an easier goal. She also hopes the plan's summary won't be a wall of pasted standards.

The math teacher plan in the `k12-lesson-differentiation` skill, from anthropics/k12-teacher-skills, addresses both. Its Learning Objective is preserved from the original lesson and stays the same across all tiers.

The Differentiation Overview is one paragraph of at most 3 sentences. It states the approach and names the prerequisite standard and the forward standard, each by code plus a short gist. Full standard text is never pasted there, since the target standard already appears verbatim in the header. For those references, Claude prefers a state standard returned by the Learning Commons Knowledge Graph when the state is known and the graph has it; otherwise it uses a CCSS proxy with a footnote reference, or a concept-level fallback.